**Worked example: how many reps one decision took**

A rep is one repetition of an eval task. The as-tool example run in anthropics/single-agent-loop-kit shows a keep-or-revert decision that needed more reps than the first round supplied. The change under test was calling the support-desk example's `diagnostics` subagent as a tool.

*Round one.* On 2026-10-09, with `KIT_MODEL=claude-opus-5`, the baseline (the system as it started) and v1 (the system with the change) each ran two reps of every task, with no harness errors. The eval then had seventeen tasks, t01 to t17, where it now has nineteen. Seventeen tasks at two reps gave 34 graded rows and 34 traces per variant. From `examples/support-desk`, this command compares the two full runs:

```bash
python3 ../../skill/scripts/compare.py example-run/as-tool/results baseline v1
```

*The check-in.* The review after the change did not land on keep, fix or revert. It put forward a narrower rerun as the way to settle the matter, and the person chose it. `plan/PLAN.md` records the rerun as asked for by the person.

*Round two.* Tasks t01 and t10 each got four more reps on both variants. Two tasks, four reps and two variants make 16 conversations. The same script compares them when given the rerun variant names:

```bash
python3 ../../skill/scripts/compare.py example-run/as-tool/results baseline-t01-t10 v1-t01-t10
```

*Outcome.* The person kept the change on its branch and did not start the other three worklist items. The run's README judges that two reps was too thin to decide on, since the decision took those 16 extra conversations. It adds that six reps, the total for t01 and t10 on each variant, is still a small number.